**Do Claude Enterprise chats expire after 30 days automatically?**

*A coworker told me everything in Claude Enterprise gets wiped after 30 days unless you opt out. True?*

No, the default works the other way around. On a Claude Enterprise plan, chat and project data is retained indefinitely unless your organization sets a custom retention period. The 30-day figure your coworker remembers is probably the minimum: it's the shortest period that the custom data retention controls accept. If nobody has configured a period, no custom retention schedule is removing your conversations or projects. A Primary Owner or Owner can set one, and data that passes it is then deleted permanently.